Indeed appears in the Claude marketplace on claude.com as an integration that a user can add to Claude. Its listing, at claude.com/marketplace/plugins/indeed, carries the tagline "Search for jobs on Indeed" and an "Add to Claude" link. The integration is described as bringing Indeed's job database and company information into conversations with Claude.